Tomás maintains a Claude Code plugin that writes files and runs shell commands on its own, and some of its actions are refused at work. He wants to know which of them look, to his organization's safeguards, like running the model's request ahead of approval.

The sec-default mod remembers the calls the model sends, and it treats these effects of a person's mod (a plugin whose behaviour lives in hooks) as matches:

- a `$.tool.call` or `$.mcp.call` of the same tool on the same arguments;
- a `$.tool.call` of a tool that runs a command or a script (Bash, PowerShell, Monitor, REPL, the desktop's workspace shell) whose input holds a remembered command or text whole;
- a write to the file of a remembered Write, Edit or NotebookEdit.

The check exists because a mod's own effects open no dialog and ask no classifier.